A QA engineer depends on a vendor's Java tool server that he cannot change. Claude Code refuses to connect, reporting that the server (Java MCP SDK 0.17.0 or older) rejected its elicitation capability, and the vendor's upgrade is weeks away.

There is a client-side alternative to upgrading. For an MCP (Model Context Protocol) server built on Java MCP SDK 0.11.0 through 0.17.0, which can't parse the `form` and `url` elicitation modes Claude Code declares in its handshake, he adds this to that server's entry in his MCP configuration and restarts Claude Code:

```json
"bareElicitationCapability": true
```

After the restart, `/mcp` shows the server as connected. The field is accepted on stdio, `sse`, `http`, and `ws` entries and requires Claude Code v2.1.281 or later. He should remove it once the vendor ships Java MCP SDK 0.17.1 or later, or Spring AI 1.0.7+ or 1.1.6+.